Four values describe what type an API key is in the Claude API's organization API key reference. A key's type can be `"legacy_admin"`, `"legacy_workspace"`, `"service_account"` or `"user"`, and code that branches on the type has these four cases to handle. The reference defines this set of values under the name `APIKeyType`.